**"Bad payload: SyntaxError: Unexpected token 'E'"**

An error like "Bad payload: SyntaxError: Unexpected token 'E'" in an MCP app's in-chat widget says nothing about size, yet an oversized tool result can produce it. The chain runs backward like this: `JSON.parse` threw because `ontoolresult` handed the widget something that was not JSON, and that happened because the host application replaced the over-cap result with a file-pointer string. This failure sequence is described in the payload-budgeting reference of `build-mcp-app`, a skill in the mcp-server-dev plugin of anthropics/claude-plugins-official.